Direct resumption of the text is the usual outcome when a fallback model takes over a Claude response that a refusal interrupted. A partial output ending in a half-written paragraph, for example, is simply carried on, with thinking off for the continuation. Only a partial output whose end was a server or MCP tool result keeps thinking on. This rule governs continued responses in fallback credit, the Claude Platform beta whose refusal token a retry redeems.